# What "request-shape capability" means

Mid-conversation system messages are classed as a request-shape capability of the Claude Messages API. The feature consists of one thing the request may contain: an entry with `role` `"system"` inside `messages`, in addition to the top-level `system` field. This JSON fragment shows the shape.

```json
{
  "messages": [
    {"role": "user", "content": "Suggest a name for a bakery."},
    {"role": "assistant", "content": "How about Second Rise?"},
    {"role": "user", "content": "Give me more options."},
    {"role": "system", "content": "From now on, answer with a numbered list."}
  ]
}
```

The system entry directly follows a `user` turn and ends the array, which satisfies the placement rules for a system message with content.

**Processing.** Such a message flows through the standard inference path. Once the response has been returned, nothing is stored server-side.

**Zero data retention (ZDR).** The status is eligible, so adding the last entry above does not in itself take a request out of ZDR. The status has a qualifier: restrictions apply to the models designated as Covered Models, and the absence of server-side storage for the feature does not lift them.

**HIPAA.** The status here is also eligible.

**Scope.** Both statuses are stated for one endpoint, `/v1/messages` with `role: "system"` messages.

Data handling and availability are separate questions. The array above can be used only where the platform, the call route and the model support it. Amazon Bedrock (bedrock-runtime) shows why the route matters: it offers the feature through InvokeModel alone, so a Converse call is not a way to deliver `{"role": "system"}` entries in `messages`. For a model without support, the alternatives are to migrate to a supported model or to use the top-level `system` field.